# Incident write-up: a one-sentence reminder that erased reasoning

**Summary.** An order-lookup assistant on Claude Fable 5.2, calling the Claude API, kept losing its earlier reasoning. Claude Fable 5.2 has preserved thinking: a replayed `thinking` block is valid only if the system prompt, tools and messages before it are unchanged.

**Investigation.** The team captured the request bodies of one conversation, one per line, and ran the Python script that diffs each request against the following one to locate edits to content already sent:

```text
python3 shared/preserved-thinking-migration/prefix_diff.py captures/conversation-0001.jsonl
```

The pairs came back as `MISMATCH` rather than `MATCH`, each with a verdict in the API's vocabulary. The attribution lines, which point to the changed site, were the useful part:

```text
messages[2] (user) content[1] (text) removed: {"text":"<reminder>Answer in one sentenc...
tools: lookup_order description changed at char 23: "...order by id." -> "...order by id. Today is 2026-09-02."
```

**Findings.** The first line showed that the harness attached a reminder text block to a user message and stripped it on the next request. The second exposed an unrelated cause: a date rendered into the `lookup_order` description, with character 23 marked as the first difference. The same kind of line also reveals a timestamp appended to the system prompt or earlier messages that were dropped, though neither occurred here.

**Classification.** The script's `pattern` value served only as a working label. It is a guess worded like the API's own, so the team let the API's response header decide wherever the two disagreed.

**Fix.** The harness stopped removing the reminder from sent messages and stopped rendering the date into the tool description.